**The ActVox plugin for Claude**

ActVox is a plugin in the Claude marketplace for working with a shared ActVox workspace from inside Claude. Its listing says that a user can both read and update the workspace, and it names five kinds of content: pages, tables, comments, files and assigned tasks. Access depends on the permissions that the user grants when signing in.

The plugin has several kinds of parts. One is a connector, also named ActVox, which connects to api.actvox.com. Four are skills, each described by the situation in which it should be used: actvox, actvox-document, actvox-html-page and actvox-team-setup. Three are slash commands, whose names begin with a slash: /actvox-inbox, /actvox-setup and /actvox-status. The last part is actvox-worker, which handles a single assignment or @mention.

Among the skills, actvox shares its name with the plugin. It applies when the user wants Claude to read or update an ActVox workspace, and its description lists pages, databases, comments, files and assigned tasks as the things in scope. The skill does this through the actvox MCP server, where MCP stands for Model Context Protocol. Its description also sets an order of operations: the skill inspects first, and it writes only when the user asks. A request to look over the comments on a page is therefore a reading job under this skill, while a change to that page waits for the user to ask for one.